**The `<p:cxnSp>` straight connector**

`<p:cxnSp>` is the element for a straight connector line in the XML reference of the pitch-deck skill, part of the Pitch Agent plugin in anthropics/financial-services. Its `<p:nvCxnSpPr>` contains `<p:cNvPr>`, a `<p:cNvCxnSpPr>` wrapping `<a:cxnSpLocks/>`, and `<p:nvPr/>`. Its `<p:spPr>` uses `prst="line"` and `<a:ln w="12700">` with a solid fill color. Setting `cy="0"` in `<a:ext>` makes the line horizontal.

```xml
<p:cxnSp>
  <p:nvCxnSpPr>
    <p:cNvPr id="15" name="Straight Connector 14"/>
    <p:cNvCxnSpPr>
      <a:cxnSpLocks/>
    </p:cNvCxnSpPr>
    <p:nvPr/>
  </p:nvCxnSpPr>
  <p:spPr>
    <a:xfrm>
      <a:off x="500000" y="2500000"/>
      <a:ext cx="5000000" cy="0"/>
    </a:xfrm>
    <a:prstGeom prst="line">
      <a:avLst/>
    </a:prstGeom>
    <a:ln w="12700">
      <a:solidFill>
        <a:srgbClr val="E67E22"/>
      </a:solidFill>
    </a:ln>
  </p:spPr>
</p:cxnSp>
```